**How much can I edit a retry that spends fallback credit?**

*I've got a credit token from a Claude refusal and I'd like to tidy up the request before resending it. Trim old thinking, pick my favorite model, that sort of thing. Fine?*

Mostly not. A retry that redeems fallback credit by sending the token is tightly constrained:

1. Its target has to be a permitted fallback model of the model you first requested. After a Claude Opus 5 refusal, that means `claude-opus-4-8`.
2. The `fallbacks` field has to be removed.
3. Earlier `thinking` and `redacted_thinking` blocks must go back unchanged. Trimming them fails the match.

Beyond that, the credit comes with rules on fields that must match, and you may change only what those rules allow. Free choice of model is available only on a retry without a token.